**Where do I paste my API key for the Speko plugin?**

You don't need to. According to Speko's Claude marketplace listing, there are "No API keys to paste." You connect the plugin by signing in once with OAuth, a sign-in flow that authorizes access to your account. If you don't have a Speko account yet, the listing says Google or GitHub sign-up works inside that same flow, so you can create the account and connect it in one pass.